How should a change to an AI helper's instructions get reviewed? The maintainers of a volunteer-shift coordinator for a food bank want such edits to go through the same history and review as their Ruby code.

The recommended workflow for Claude Managed Agents supports this. Agent definitions and environment definitions are kept as version-controlled files, and the `ant apply` command of the `ant` CLI syncs them to the platform. The work then divides in two. The CLI owns the control plane, meaning it creates and updates agents and environments. Application code owns the data plane, meaning it starts sessions by passing the stored agent ID to `client.beta.sessions.create`.

For the food bank, a maintainer edits a file, commits it and runs `ant apply`, while the Ruby app keeps opening sessions. In-code creation with `client.beta.agents.create` remains for cases that must be provisioned programmatically.